**`--append-subagent-system-prompt` and `--append-subagent-system-prompt-file` in Claude Code**

The Claude Code flags `--append-subagent-system-prompt` and `--append-subagent-system-prompt-file` are mutually exclusive, so a single command may include one of them but not the pair. If both are passed, Claude Code reports this command-line error:

```text
Error: Cannot use both --append-subagent-system-prompt and --append-subagent-system-prompt-file. Please use only one.
```

Removing either flag from the command resolves the conflict, as the message itself instructs.